**Q: Do I have to apply my skill first, grab its ID, and paste that into the agent file? Seems clunky.**

You can skip all of that. In files synced by the Anthropic CLI's `ant apply` (`ant` 2.18.0 or later), Claude Managed Agents resources refer to each other by path, relative to the file that names them:

```yaml
# frontmatter of agents/summarizer.md
skills: [../skills/pr-summary]
```

```yaml
# frontmatter of deployments/nightly.md
agent: ../agents/summarizer.md
environment_id: ../environments/cloud.yaml
```

`ant apply` also applies whatever the files you pass refer to, works in dependency order, and fills in the IDs. Applying the agent file therefore applies the skill too. Two cases still take IDs: resources these files don't manage, and `vault_ids` on a deployment, which takes `vlt_...` IDs.